To look up a single organization invite whose ID you already know, send an HTTP GET request to `/v1/organizations/invites/{invite_id}` on the Claude API, with the ID filled into the path. The Claude API reference calls this operation Get Invite and places it with the beta organization endpoints, so it should be treated as a beta part of the API.